**`allowedPluginMcpServers` in Claude Desktop**

`allowedPluginMcpServers` is a key that Claude Desktop v2.2553.0 (2026-09-17) added for third-party (3P) deployments. When it is set, Cowork, Chat and Code sessions connect only the plugin MCP (Model Context Protocol) servers whose URL matches an entry, and an empty list allows none. These servers come in addition to `managedMcpServers` and organization plugins, and the restriction holds even when `managedMcpServers` is empty. Setting the key also makes the app stop starting plugin MCP servers on the device, except for organization plugins.